**Sign-off form: first end customer on an EFS project in Google Cloud**

Use this form when a platform running Enterprise Frontier Safeguards (EFS, beta; Google Cloud says Preview) on Claude Models on Google Cloud (Google managed) brings on its first end customer. Tick the items in order.

**A. Scope**
- [ ] The end customer is new, uses our product, and uses our bucket. If any of these is false, stop: special cases change the onboarding steps.

**B. Credentials (once, before the first end customer)**
- [ ] `unset ANTHROPIC_AUTH_TOKEN` has been run, removing the admin token exported during storage setup.
- [ ] The operator has left the admin profile in the `ant` CLI.
- [ ] The operator is signed in with the CLI to the default workspace, or holds another credential for onboarding calls.

**C. Onboarding sequence (repeated for each end customer)**
- [ ] 1. Matched against Anthropic's eligibility list.
- [ ] 2. User profile created and marked as eligible.
- [ ] 3. Profile confirmed active.
- [ ] 4. Test request sent with the profile's ID.

**D. Gateway behavior**
- [ ] Requests carry the profile ID in the `anthropic-user-profile-id` header.
- [ ] If our gateway forwards headers supplied by end customers, it overwrites this header with the correct profile ID instead of passing along an incoming value.

**E. Evidence**
- [ ] Output of `gcloud storage ls --long --recursive gs://YOUR_BUCKET_US/slab/` is attached and shows a new file, which should appear within a few minutes of the test.

Real traffic stays off until section E is complete.